**An API key is exported, yet the command used other credentials**

A shell has `ANTHROPIC_API_KEY` set, but an `ant` CLI call to the Claude API ran under a named profile instead. On the latest version of `ant`, this is expected whenever the command includes `--profile`: the flag wins over that variable, and over `ANTHROPIC_AUTH_TOKEN` as well.

```bash
ANTHROPIC_API_KEY="$SOME_KEY" ant models list --profile work
```

The profile named `work` (a placeholder name) is the one used for this command.